An integration that reads both adoption data and spending data for a Claude Enterprise organization may mix current and legacy endpoints. Its calls for user activity, summaries, and project, skill, and connector usage are not legacy. Its cost and usage calls keep working and can be moved to the Usage and Cost Analytics API, the choice for new work. Those legacy but supported calls are the Claude Enterprise Analytics API's `cost_report`, `usage_report`, `user_cost_report`, and `user_usage_report` under `/v1/organizations/analytics/`.